Concurrent Ruby programs calling Anthropic's API through the official gem benefited from two additions on 2025-04-08. HTTP requests could overlap inside a single Fiber (Ruby's pausable, lightweight unit of execution), and the SDK's enum classes became thread safe for use across threads. Both improvements came with the alpha release 0.1.0-alpha.1 of the Anthropic Ruby SDK.